**Empty-output validation in `FlexibleOrchestrator`**

`FlexibleOrchestrator`, the Python class in the Claude Cookbook orchestrator-workers recipe, checks every worker's output before storing it. When the extracted content is missing or only whitespace, the class prints a warning and substitutes a placeholder of the form `[Error: Worker '<type>' failed to generate content]`. The run then continues.

```python
if not worker_content or not worker_content.strip():
    print(f"⚠️ Warning: Worker '{task_info['type']}' returned no content")
    worker_content = f"[Error: Worker '{task_info['type']}' failed to generate content]"
```

In this code `worker_content` is the text taken from the worker's `<response>` tags.